Access to all sessions in a self-hosted Claude Managed Agents environment is more than a single-session container should hold. Starting with Go SDK 1.72.0, TypeScript SDK 0.125.0, Python SDK 1.5.0 and `ant` CLI 1.32.0, the worker in such a container operates on its work item's secret alone, injected as `ANTHROPIC_WORK_SECRET`. The environment-wide credential that the orchestrator therefore leaves out of the container's variables is `ANTHROPIC_ENVIRONMENT_KEY`.